**Outgrowing the Anthropic-hosted VM in Claude Code**

Some jobs need more than the approximate 4 vCPUs, 16 GB of RAM, and 30 GB of disk that an Anthropic-hosted Claude Code cloud session provides. If you have suitable hardware of your own, run Claude Code there through Remote Control. If your organization operates its own compute and you want to keep using cloud sessions, run them in a self-hosted environment instead.